**Worked example: reading one verdict from a per-case eval auditor**

A team evaluating tool use in a Claude API application runs a per-case LLM auditor, one isolated model call for each eval case. For a case that asks the agent to look up a fact about a famous company, the audit prompt includes this block:

```
PROMPT:
{prompt}

REFERENCE ANSWER:
{gold}

GRADER BEHAVIOUR:
{grader_description}
```

The placeholders hold the case's prompt, its reference answer and an account of how pass or fail is decided. The auditor is told to be conservative and to flag an issue only when reasonably confident. Each issue gets a yes or no, and a yes carries a one-line reason. An abridged verdict, showing two of the flags, might read:

```json
{"case_id": "case-042",
 "flags": {
   "ambiguous": {"flagged": false, "reason": ""},
   "answerable_from_memory": {"flagged": true, "reason": "Subject is a widely known company."}
 },
 "overall": "review"}
```

The `overall` field takes one of `"ok"`, `"review"` or `"broken"`. The team groups all verdicts by flag type and lists the top issues with example case IDs such as `case-042`.

The raised flag points to a known weakness. A case about a real, named entity may be answered from recall even when retrieval was the intended test, so the team swaps in an obscure or synthetic subject.

With the case open, they apply two more checks. They pass its gold answer through the grader to confirm that it passes, since a case nobody passes is more often broken than hard. They also search the prompt, few-shot examples, system message, tool descriptions and agent-readable files for the answer or a near-paraphrase, which would be label leakage.